**Threat model: what a three-agent split shares in Claude Managed Agents (beta, Python)**

One recommended design for an agent that reads the web and also acts divides the job within a multiagent session. The lead, which is the agent the session runs, has no built-in tools and lists a fetcher and a writer in the `predefined_agents` list of its `subagents`. The fetcher gets only `web_fetch` and `web_search`, each limited by `allowed_domains`. The writer gets the acting tools and no web tools:

```python
writer_tools = [
    {
        "type": "agent_toolset_20260401",
        "default_config": {
            "enabled": False,
            "permission_policy": {"type": "always_ask"},
        },
        "configs": [
            {
                "name": "write",
                "enabled": True,
                "permission_policy": {"type": "auto"},
            },
            {
                "name": "bash",
                "enabled": True,
                "permission_policy": {"type": "always_ask"},
            },
        ],
    },
]
```

**Threat: outside text reaches the writer.** The fetcher's short results follow a format you request in its system prompt, but untrusted pages are their raw material and the lead can relay them. For that reason the writer's tools above use `auto` or `always_ask`.

**Threat: data leaves through the fetcher.** Some of what it reads can go to sites on its `web_fetch` list, and to the search provider by way of its queries.

**Threat: shared resources.** Tools and conversations are separate, but the sandbox, its files and the vault credentials are common to all agents in the session. Stronger isolation takes two sessions, each with its own environment and vault, with your application carrying only fixed fields such as an order ID between them.

**Threat: an exposed key.** Archiving or deleting the credential or vault removes the secret from running sessions without a restart, subject to a delay, and the sessions keep running until interrupted. A token already fetched with the secret stays in the sandbox. Rotate the key at the issuing service.